`CMA_MAIL__PORT`, like its settings file form `mail.port`, must not be `465` on a self-hosted Claude Managed Agents server. With that value the server doesn't start. The setting names the port of the SMTP server that carries risk detection emails, and the Managed Agents server connects to it only with STARTTLS. This configuration therefore prevents startup:

```yaml
mail:
  port: 465
```

Removing the `port` line returns the server to the default, `587`.